Suppose a self-hosted sandbox worker on Claude Models on Google Cloud (Anthropic managed) polls for work successfully and then gets an HTTP 403 error when it sends tool results. Polling passed because of `environments.processWork`, but tool results need the IAM permission `sessions.update`. Other steps of running a session have their own requirements, for example `sessions.get` to read the session and its events and `skills.get` to download the agent's skills. Either `roles/claude.user` or `roles/claude.admin` includes every permission that such a worker requires.